An agronomy startup offers farmers a chat assistant that diagnoses crop problems through the Claude API. One engineer has found a one-line change that makes the model work less hard on each question, and he wants to slip it into Friday's release because the savings look large.

That setting is `effort`, and it is one of the tradeoff levers on the Claude API, along with budgets, model choice and multi-model architectures. Every tradeoff changes what the model can do, so accuracy should never be traded for cost silently. The quality cost stays unknown until an eval runs.

The engineer should run the lower `effort` against the project's eval, present the measured quality cost beside the savings, and apply the change only after the product owner explicitly accepts it. Cost per completed task is the unit to compare, since a failed answer still bills its tokens, and so does the retry.